A mock-interview app offers a fresh session once the conversation passes a size the developer picked. After an optimization that sends only the candidate's newest answer each turn, the offer never appears, because the app now measures that tiny payload.

The optimization was message threads, the Claude Messages API beta (header `message-threads-2026-08-12`) that keeps earlier turns on the server. Threads don't support token counting, so the app can't pass `thread` to token counting and get the stored conversation's size.

The right input is the full conversation from the app's own copy, together with `system` and `tools`, counted without `thread`. Those two fields are easy to forget, since continue requests must leave them out and only the create request sent them. The app needs that local copy anyway, to replay the conversation after a 404 `thread_not_found`.